Part 5 of the privacy-legal plugin's cold-start interview, "Outputs and policy document location", takes about 1 minute. It asks where completed privacy impact assessments (PIAs), data processing agreement (DPA) reviews and triage results are saved, as a folder path or shared drive location. It also asks where the actual privacy policy document lives, the one published or shared with customers, and whether output files follow a naming convention such as `PIA_FeatureName_YYYY-MM-DD` or are ad hoc. The plugin is in Anthropic's claude-for-legal repository.